To follow grading progress in a Claude Managed Agents session by webhook, an endpoint needs a notification each time the outcome grader completes an iteration. The type to subscribe to is `session.outcome_evaluation_ended`. Delivery order is not guaranteed, and `session.status_idled` may arrive ahead of it. A different need is keeping a local copy of a session accurate after a rename or a configuration change, and the type for that is `session.updated`. The Python SDK's beta client can then refresh the copy from an `event` returned by `client.beta.webhooks.unwrap()`:

```python
if event.data.type == "session.updated":
    session = client.beta.sessions.retrieve(event.data.session_id)
```